To get a job-advert rewriter running on Azure Kubernetes Service (AKS), someone hardcoded the tenant and identity values in a startup script. With Entra Workload Identity, used for Workload Identity Federation (WIF) to the Claude API, the `azure-workload-identity` webhook supplies `AZURE_FEDERATED_TOKEN_FILE`, `AZURE_CLIENT_ID` and `AZURE_TENANT_ID` itself. It does so when the pod carries the label `azure.workload.identity/use: "true"` and its `serviceAccountName` names an annotated ServiceAccount. The webhook takes `AZURE_CLIENT_ID` from that annotation, which holds the user-assigned managed identity's Client ID.

```yaml
apiVersion: v1
kind: ServiceAccount
metadata:
  name: claude-inference
  namespace: inference
  annotations:
    azure.workload.identity/client-id: <IDENTITY_CLIENT_ID>
---
apiVersion: v1
kind: Pod
metadata:
  name: inference-worker
  namespace: inference
  labels:
    azure.workload.identity/use: "true"
spec:
  serviceAccountName: claude-inference
  containers:
    - name: app
      image: your-registry/inference-worker:latest
```

The label goes on the pod, while the annotation goes on the service account.